**No building on unseen verdicts**

Before any work rests on the decision about an agent, such as folding it into the main agent or keeping it, the person has to have seen that decision. Claude is instructed not to build on a verdict that has not been shown to them. After the person agrees, Claude marks this in the plan's status list by ticking "Verdicts agreed". The rule closes Step 0 (Audit) of the skill in Anthropic's single-agent-loop-kit repository, which moves multi-agent systems toward one agent loop.